**Q:** I've always put my growth assumptions in first and dropped the historical numbers in afterward. That's the order Claude follows with the 3-statement-model skill too, isn't it?

**A:** No, historical data goes in first. The 3-statement-model skill, part of the model-builder plugin in Anthropic's anthropics/financial-services repository, sets out a five-step safe data entry process. Claude first identifies the exact cells designated for input, which are usually highlighted or labeled. Second, it enters historical data and verifies that formulas calculate correctly for those periods. Third, it enters the assumption drivers that feed the forecast calculations. Fourth, it reviews the calculated outputs to confirm the formulas work as intended. Fifth, if a formula cell must be modified, it documents the original formula before making the change.